# Release checklist for MCP SDK maintainers adopting SEP-2106

This checklist covers an SDK release that adopts SEP-2106, the Model Context Protocol (MCP) proposal created on 2026-01-06, now Final, which loosens `inputSchema`, `outputSchema` and `structuredContent` to JSON Schema 2020-12. The first two fields describe a tool's arguments and result, and the third carries the result's JSON value.

**Types**
- Regenerate the types so that `structuredContent` is `unknown` and both schema fields are open-ended.
- Where it is ergonomic, maintainers SHOULD add typed helpers, such as generics over a tool's `outputSchema`, so that users avoid hand-written narrowing guards.

**Release notes**
- Maintainers SHOULD document the migration, calling out that the type change breaks source code for typed consumers.
- Describe the change as backward compatible on the wire, with nuances that turn on whether the client or the server is the older party.

**Guidance for server authors**
- A server that wants to behave as it always has requires no migration.
- A server that returns an array or a primitive in `structuredContent` MUST emit a `TextContent` block with the serialized JSON as well. That block is the fallback for older clients that cannot interpret a non-object value.

**Guidance for client authors**
- Clients written before the proposal keep working with servers that return only objects.
- A client that wants the new flexibility accepts whatever JSON value arrives in `structuredContent` and, if the tool has an `outputSchema`, validates the value against it.

Before publishing, compare the release with the current MCP specification and its changelog, because a Final SEP does not reflect protocol changes made after finalization.